A volunteer who codes for a youth robotics league wants a Claude-powered helper for rulebook questions, and she is unsure what to set up first.

The shortest working flow in Claude Managed Agents has four steps, in this order:

1. Agent
2. Environment
3. Session
4. Stream

Two of these pieces have lifecycles that matter once the season starts. An agent supports create, update, list-versions and archive operations. When the league revises its rules, she updates the existing agent and can list its versions. When the league retires the helper, she archives it.

A session moves through status transitions, and the statuses include idle and terminated. These are two separate statuses with their own meanings, so her code should check which one a session is in.